A blind teaser, which is an anonymous one-page company teaser, can be requested from the Investment Banking plugin with or without naming a company. Given a name, Claude is instructed to use it; given none, Claude is instructed to ask the user for the company details to anonymize. The teaser itself is created after loading the plugin's `teaser` skill. These instructions belong to the `/teaser` command, whose file sits at `plugins/vertical-plugins/investment-banking/commands/teaser.md` in anthropics/financial-services, Anthropic's repository on GitHub.